Both `satisfied` and `failed` move a Claude Managed Agents (beta) session to `idle`, for opposite reasons. They are values of `result` on `span.outcome_evaluation_end`, the event that reports a grader's verdict on an outcome (a task scored against a rubric). `satisfied` is terminal for that outcome: the artifact met the rubric. `failed` means that the rubric fundamentally does not match the task. One cause is a `description` and a `rubric` in the `user.define_outcome` event that contradict each other.